Before signing off a release, Fatima, a QA analyst at a remote interviewing service, wants a short set of checks showing that the embedded Zoom video interface works from start to finish.

The quick probes in the UI Toolkit runbook of the partner-built Zoom plugin (anthropics/knowledge-work-plugins) give her three. The first is that the token endpoint returns a JSON token. The second is that `joinSession` succeeds and session events fire. The third is that closing the session cleans up the container without errors. Together they cover getting credentials, entering a Zoom UI Toolkit session and leaving it. Fatima can run them in that order, noting which probe fails first; the runbook intends checks like these to come before deep debugging.